Coding work reliably repays an early consult with a stronger advisor model, so an executor model that holds back on that call loses quality. Research and lookup work is different: there a low call rate is appropriate. Both outcomes come from one tendency in Claude Haiku 4.5, which follows the default guidance of the advisor tool (beta, type `advisor_20260301`, Claude API) conservatively when it is the model running the task.